**`items.sources.enabled.slack_parent_channel`**

`items.sources.enabled.slack_parent_channel` is a read-only nested attribute in the `anthropic_beta_claude_tag_slack_workspaces` data source, which ships with the Anthropic Terraform provider (public beta). It is one of six settings levels listed under `items.sources.enabled`, the record of where the `enabled` setting comes from. Its only field is the String `slack_channel_id`, which here is the parent channel's identifier and starts with `slch_`.

```
items.sources.enabled.slack_parent_channel.slack_channel_id
```